Before devices move to Claude Desktop 18.57950.1 or later, an administrator should review the hooks that are set up on Linux SSH hosts. The reason is that those versions begin, by default, to run one of the host's hooks whenever a user starts a remote session with **Worktree** on. That hook executes under the SSH user's account, and the sandbox doesn't contain it. Its name is `WorktreeCreate`, and it makes the folder that the session works in.